An inspection app for rental bicycles runs on Claude Haiku 4.5. Its developer predicts the size of each request by adding up messages and ignoring all earlier reasoning, because this model has past reasoning removed from the history. The prediction runs low whenever the app sends back the output of its parts-lookup tool.

The removal comes later than she assumed. Claude Haiku 4.5 is one of the models on which the Claude API strips previous thinking blocks, but a thinking block that accompanies a tool request is held over. It stays in the input together with its tool result, and it counts toward the context window, until the next user turn. Her estimate for the request carrying the `tool_result` must therefore include those thinking tokens. Only when the mechanic sends a new message does the API drop that block. The token counting API can estimate a request before it is sent.